A bookshop's recommendation assistant had live stock counts in a tool description. The developer removes them, ships the cleaner definition to all traffic, and sees chats that were already open lose reasoning again on Claude Fable 5.1.

Preserved thinking does not distinguish a repair from a bug. The Claude API compares each replayed `thinking` block's `signature` with the system prompt, tools and earlier messages in the request. A fix that changes `system`, `tools` or the opening message is therefore an edit like any other.

The rollout needs two paths. New conversations start with the corrected tool definition and keep it frozen. Conversations already running keep the `system`, `tools` and opening message from their last successful request, stale stock count included, and replay those values unchanged. This is the general rule for running conversations, and it has some exceptions.